Warehouse robots generate fault logs, and the firm that services them wants an agent built with Managed Agents to skim routine logs cheaply and dig into rare ones. The lever is effort, which sets how many tokens Claude spends. It is placed as `effort` on the agent's model object, or in a session's model override.

The platform choice decides whether that route is listed. Effort through Managed Agents appears on the Claude API, Amazon Bedrock, Claude Platform on AWS and Claude Models on Google Cloud (Anthropic managed). By contrast, Amazon Bedrock (bedrock-runtime), Claude Models on Google Cloud (Google managed), Microsoft Foundry (hosted on Anthropic) and Microsoft Foundry (hosted on Azure) list effort for the Messages API only, where it is sent as `output_config.effort`. Supported models vary by platform, so the firm also checks its chosen model.